**What the Claude Cookbook RAG judge tolerated**

The LLM judge in the Claude Cookbook guide to retrieval augmented generation (RAG), published July 2, 2024, was Claude 3.5 Sonnet comparing each generated answer with a reference answer. It graded on substance. In the recorded evaluation it marked answers correct when the phrasing differed from the reference, when the format differed (bullet points, for example), and when the answer added detail that did not contradict the reference. It also passed an answer that lacked a supplementary detail, since the core information was still present.